**The `thinking` field of an update block is a summary**

In a progress update block (Claude API beta, supported models such as Claude Mythos 5.2), the `thinking` field does not hold the complete note that Claude wrote before the tool call. It holds a summary, usually a sentence or two long, and that length is nothing to depend on. The complete note is still recoverable for the model: returning the block in a later request gives Claude all of it.